**An annotation default that does not apply to `always_ask` (TypeScript Agent SDK)**

Leaving an annotation unset and relying on its listed default can let the auto mode classifier approve an `always_ask` call in `auto` or `plan` mode. The annotation in question is `destructiveHint`. `ToolAnnotations` gives its default as `true`, but Claude Code treats a missing value as `false` for these calls, so write it out. Policy lists need at least Agent SDK v0.3.301 and Claude Code v2.1.301.

```typescript
tool(
  "delete_record",
  "Delete a customer record by ID",
  { id: z.string() },
  async ({ id }) => ({ content: [{ type: "text", text: `Deleted record ${id}` }] }),
  { annotations: { destructiveHint: true } }
);
```